Branch names and PR titles count as untrusted markup when values taken from them end up on a project status page. Where such values appear in visible cells they are entity-encoded, and where they are stored in the `artifact-state` JSON block, each `<` character becomes `\u003c`. This handling is required by the project-artifact skill from anthropics/claude-plugins-official, which builds status pages for software projects whose workstreams are pull requests.